A `claude -p` run that never exits may be loading a Claude Code mod that submits a new prompt whenever a turn ends, creating an endless chain of turns. There are two ways to break the chain. If you control the shell command, add `--max-budget-usd` or `--max-turns`, as in `claude -p "find the TODOs" --max-turns 5`; on reaching the limit, Claude Code v2.1.299 or later refuses the mod's following prompt and the run finishes. If others launch the run, write the mod so that it submits nothing more after completing its work.